**Annotated reference: a subagent definition in Anthropic's "Skills explained" guide**

Subagents are self-contained agents with their own context and tool permissions. Anthropic's March 5, 2026 guide "Skills explained" configures two of them in its competitive-analysis research agent example, in a step marked "Claude Code/SDK only". One of the samples reads:

```
name: market-researcher
description: Research market trends, industry reports, and competitive landscape data. Use proactively for competitive analysis.
tools: Read, Grep, Web-search
---
You are a market research analyst specializing in competitive intelligence.

When researching:
1. Identify authoritative sources (Gartner, Forrester, industry reports)
2. Gather quantitative data (market share, growth rates, funding)
3. Analyze qualitative insights (analyst opinions, customer reviews)
4. Synthesize trends and patterns

Present findings with citations and confidence levels.
```

Both sample definitions in the guide share this layout:

- `name` identifies the subagent.
- `description` states what the subagent does and when to use it. This one covers market trends, industry reports and competitive landscape data, and it asks for proactive use in competitive analysis.
- `tools` lists the subagent's tools, which here are Read, Grep and Web-search.
- `---` divides those fields from the role instructions that follow.

Below the separator, the market researcher's instructions move from finding authoritative sources to collecting numbers, then to weighing opinions and reviews, and finally to synthesis. Its findings are to be presented with citations and confidence levels.

A subagent's expertise can also come from Skills, which are folders of instructions, scripts and resources that Claude loads when relevant. The guide suggests pairing the two when specialized expertise is wanted in a subagent. Its example is a code-review subagent that uses Skills for language-specific best practices, joining the independence of a subagent with the portable expertise of Skills.